**Q: I've negotiated plenty of indemnities. My understanding is that /review-contract reads the indemnity alongside the liability cap rather than in isolation. Is that so, and what else does it cover?**

That's right. The /review-contract skill in Anthropic's legal plugin tells Claude to review how indemnification relates to the limitation of liability clause, and whether the indemnity is capped. It notes that indemnities are often subject to the overall liability cap and sometimes uncapped. Claude also checks whether the indemnity is mutual or unilateral and what triggers it: IP infringement, data breach, bodily injury, or breach of reps and warranties. On procedure, it looks at notice requirements, the right to control the defense and the right to settle. It also asks whether the indemnitee, the party being indemnified, must mitigate.